After a long weekend, Declan, the founder of a four-person invoicing startup, finds the support queue full. He has half an hour before the team meeting and needs to know which tickets are pressing, what they have in common, and who should take each one.

The company's tickets live in Gleap, and the Gleap plugin for Claude includes a skill for this job, called `triage-inbox`. It triages the Gleap support inbox in three steps. It finds what needs attention now, groups it by theme, and proposes an assignment and a priority for each ticket.

The skill is meant for requests such as triaging or reviewing the queue, so Declan can ask Claude, "Review the queue." The assignments and priorities come back as proposals, which he can bring to the meeting.